The vertical scale on a property manager's rent-income chart shows long raw numbers, and she wants every tick to read like $1.5M without typing each label by hand. The data-visualization skill in Anthropic's Data Analyst plugin defines `format_number(val, format_type='number')`, a helper that shortens values with B, M or K and adds a `$` prefix for the `'currency'` type. The skill attaches this helper to a matplotlib axis in one line:

```python
import matplotlib.ticker as mticker

ax.yaxis.set_major_formatter(mticker.FuncFormatter(lambda x, p: format_number(x, 'currency')))
```

`mticker.FuncFormatter` wraps a small function, and `set_major_formatter` installs it on the y-axis of the chart `ax`. The function passes each tick value `x` to `format_number` with the `'currency'` type. A tick at 1500000 then appears as `$1.5M`, and a tick at 800 appears as `$800`.